Sending a job candidate the wrong interview hour loses that candidate, which is why a time-zone mistake is far more serious in an outward action than in a summary, where it merely embarrasses. Interview invitations from the `hiring-screener` skill and call time blocked by the `lead-triage` skill are both exposed to this unrecoverable kind of error. The distinction is drawn by the chain-seams guide in Anthropic's Small Business plugin.